**All I've got is a meeting transcript, a few voice memos, and half-finished notes. Do I need to tidy these up before Claude Cowork can make a deck or a report?**

You don't. Claude Cowork, the paid-plan feature that carries out multi-step tasks for you, is designed to start from material like that. It can create slide decks from rough notes or meeting transcripts, and it can turn messy inputs such as voice memos and scattered notes into polished documents.

In your case, you could ask for a presentation built from the meeting transcript and a written report built from the memos and notes. If the material sits in a folder on your computer, connect that folder so Claude can read it.